A rise in annual recurring revenue from $1M to $240M is one of the results that Anthropic reports for a customer whose AI-native platform scaled with Claude. That customer is Replit, which runs Claude on Google Cloud's Agent Platform to let people with no coding experience build and deploy software. The revenue figures come from Anthropic's Replit case study.